**The capitalized method in the Zoom Virtual Agent web method list**

Most Zoom Virtual Agent web methods begin with a lowercase letter, as `endChat()` and `updateUserContext()` do, but one begins with a capital C. That same method accepts an `id` along with an optional `channel` argument. In the method list kept by the Zoom plugin's virtual-agent skill, part of a partner-built plugin for Claude, it is written as follows:

```
ChangeCampaign(id, channel?)
```